**Q: Honestly I can't remember what I've sent the IRS so far this year. Will that block the quarterly estimate in Anthropic's Small Business plugin?**

It won't. Before doing any math, the tax-season-organizer skill has Claude ask: "How much have you already paid in estimated taxes so far this year?" That figure is subtracted when working out the next payment. If you don't know it, Claude notes that it will calculate your total liability instead. You can then subtract your payments yourself, or check the amount with your accountant, who is the intended reader of the prep material the skill produces.